Hobbyists paste months of water-test logs into an aquarium care app, then work out with Claude Opus 5.6 why their corals are bleaching. Once the cause is found, the questions turn simple ("How often do I feed the clownfish?"). The developer wants Claude to spend less on those answers without giving up the cached log at the start of the conversation.

Per-message effort, a beta feature of the Claude API, is built for this case. The app adds a `role: "system"` message that carries a new effort level for later turns, and it leaves the request's top-level effort value alone. Everything before that message stays unchanged, so the cached prefix still matches. The same mechanism can raise the level again when a harder problem comes up. Requests need the `mid-conversation-output-config-2026-07-01` beta header and a supported model, such as `claude-opus-5-6`.